**Template: what to ask your network and admin teams for before an MCP tunnel uses a forward proxy**

Copy this request when a Claude Enterprise MCP tunnel stack will connect to Anthropic through your HTTP forward proxy, and delete the parts that don't apply.

> **Subject: forward proxy access for our MCP tunnel**
>
> **In every case**
> - Please send us the address of a forward proxy that allows the stack's connections to Anthropic.
> - Please tell us the proxy's egress address. If our organization has an IP allowlist, that address needs an entry on it.
>
> **Does the proxy intercept TLS?**
> If it doesn't, our work is short: we set the proxy's address, the proxy gets configured, and we continue the deployment.
>
> If it does and we build images for TLS interception, we need your copy of the proxy's root certificate authority (CA) certificate. On our side we'll provide Docker, cosign 3 or later, a container registry and our chosen certificate option.
>
> **If we exempt the tunnel client from inspection**
> Two hostnames need an exemption. This hides the tunnel's connect token from the proxy. Please note that the exempt connections won't carry a Tenant Restrictions header, so Tenant Restrictions won't apply to them.
>
> **If we inspect all connections**
> The proxy needs WebSocket settings. It will be able to read the setup token and the connect token, so we'll pick this option only if we trust it with both.

One task under full inspection falls to the owners of the MCP servers: each server should require OAuth. Once the tunnel client's image trusts the proxy's CA, the proxy is able to send requests of its own to those servers.